**The GitHub access check in `/schedule`**

When `/schedule` creates a cloud scheduled task (formerly a routine, in research preview) from the Claude Code CLI, Claude checks whether your account has GitHub access for the repository you ran the command from. Scheduled tasks need that access to clone repositories. If access is missing, Claude adds a setup note that names how to grant it. GitHub access can be granted in two ways. On Team and Enterprise plans, an Owner of your Claude organization has to turn on each method before you can use it.